**"Didn't Microsoft retire that?"**

At a team meeting, an IT lead named Ravi proposes checking Office's record of add-in events, because PowerPoint keeps hanging for a trainer who uses Claude for M365 inside the app. A colleague objects that Microsoft dropped that tooling, so there is nothing left to check.

The colleague is thinking of a different item with a similar name. Microsoft no longer supports the Office Telemetry Dashboard, but it keeps the Office Telemetry Log. The log can list add-in CPU and runtime error events, and admins can still use it to investigate Claude for M365 problems on Windows.

Ravi turns on the `EnableLogging` policy, because the log records events only after that. He then opens `%LOCALAPPDATA%\Microsoft\Office\16.0\Telemetry` and checks events near the time of the next hang.